**An internal server with no private address**

Henrik runs networks for a telecom carrier that numbers its whole internal network from address space it owns publicly. His internal Claude Code sign-in server therefore has a public IPv4 address, and `/login` refuses it.

The server is a Claude apps gateway, and the fix is the `gatewayInternalNetworks` managed setting. It is meant for organizations whose internal network uses a public IPv4 block they own, such as a carrier's space or a legacy `/8`. Once Henrik lists his block, `/login` accepts a gateway inside it when the developer's machine connects from an address in the same block.

Developer machines need Claude Code v2.1.268 or later. Earlier versions ignore the key and apply the private-address rule.

The setting doesn't make it safe to expose a gateway to the internet. A trusted gateway can push settings that run commands on developer machines, so Henrik keeps it unreachable from outside.